Mei, a journalist, asked a research agent about trends and now wants detail on the second item without repeating herself. She runs the claude-cookbooks local Docker research agent from Anthropic in hybrid mode, the path with a server. Conversations there are identified by a session ID in the URL, and posting again to the same ID continues the conversation. The README's example uses `demo-1`:

```bash
curl -N -X POST http://localhost:8000/sessions/demo-1/messages \
  -H 'Content-Type: application/json' \
  -d '{"prompt":"What are the latest AI agent trends?"}'

curl -N -X POST http://localhost:8000/sessions/demo-1/messages \
  -H 'Content-Type: application/json' \
  -d '{"prompt":"Tell me more about the second one."}'
```

The endpoint creates a session that does not exist and resumes one that does. Since both requests name `demo-1`, the agent remembers the first turn and can tell what "the second one" refers to. Each response streams only the new turn's events.